# Design note: lining up a sample chat with the `get_quote` tool

**System:** Anthropic's Acme Insurance support chatbot (Claude API, Python, Claude Opus 5.6).

**Principle.** Sample interactions in a support prompt should represent the ideal customer conversation, and they can include guardrails and tool calls. Acme's `EXAMPLES` string has five samples. Four deal with a product Acme doesn't sell (commercial insurance), business hours, car insurance offerings and electric car insurance. The fifth, a quote request, leads toward a tool call.

**Layout.** The string begins with one introductory sentence. Numbered tags from `<example 1>` to `<example 5>` surround the exchanges, `H:` labels the customer and `A:` labels the assistant. This excerpt omits samples 1 to 4:

```text
Here are a few examples of how you can interact with customers:

<example 5>
H: I'd like to get a quote for my car insurance.

A: Certainly! I'd be happy to help you get a quote for your car insurance.
To provide you with an accurate quote, I'll need to collect some information about your vehicle and the primary driver.
Let's start with the basics:

1. What is the make and model of your vehicle?
2. What year was it manufactured?
3. Approximately how many miles have you driven?
4. What is the age of the primary driver?

Once you provide this information, I'll use our quoting tool to generate a personalized insurance quote for you.
</example 5>
```

**Fit with the tool.** The four questions gather the five inputs that the client-side `get_quote` tool requires:

```python
"required": ["make", "model", "year", "mileage", "driver_age"],
```

The sample reply names no price. It collects the details and announces that the quoting tool comes next. The tool definition performs no calculation either: it signals to the application that a tool should be used with the arguments Claude specifies.